**Batch-editing photos with functions the plug-in already has**

Cropping, tagging and exporting are already written as functions in a photographer's editing plug-in. Its author would like Claude to string them together for requests such as "tag the portraits and export them small," with little rewriting.

Client-side direct execution does this. It is a self-hosted version of programmatic tool calling, the pattern where Claude writes code that calls your tools. The author gives Claude a code execution tool and describes which functions are available in that environment. When Claude calls the tool with code, the plug-in runs that code locally, where the functions are defined.

The danger is real: the code is untrusted and runs outside any sandbox, and tool calls can be vectors for code injection. This approach is appropriate only when the application can safely run arbitrary code, the smallest implementation is wanted, and Anthropic's managed offering doesn't fit.